**`cleanupPeriodDays` and `showThinkingSummaries` in Claude Code 2.1.89**

`cleanupPeriodDays: 0` in settings.json is rejected with a validation error as of Claude Code 2.1.89. Before that release, the value silently disabled transcript persistence. `showThinkingSummaries` is the other settings.json key tied to this version: thinking summaries are no longer generated by default in interactive sessions, and this value restores them:

```
showThinkingSummaries: true
```